A custom `/message-sweep` skill in Claude Cowork is a saved version of the task that groups unread Slack, Teams and Gmail messages by topic. It carries its author's channel list and skip rules, the rules about which messages to leave out. The skill can be shared: teammates who use the same channels get the same sorted sweep, and new joiners inherit the watch-list on day one.